**Is there any rate limit on workload authorization grants? We're about to launch many agents at once.**

Yes. A grant is the short-lived JWT that Anthropic signs and exchanges for an MCP server access token, as part of the workload authorization grants beta in Claude Managed Agents. Anthropic caps the number of grants it will sign for an organization in each minute.

Going over the cap affects calls that need a new token: they fail until the next minute begins. Keep in mind how tokens are scoped when you plan the launch. Each agent needs its own token for each `wag` credential, while all sessions of one agent on that credential share a token.